Two AWS-related options and one Google Cloud option exist for defining a Claude agent once and referencing it by ID across many sessions. They are Amazon Bedrock, Claude Platform on AWS, and Claude Models on Google Cloud (Anthropic managed), and they sit alongside the Claude API. On Amazon Bedrock, parts of the feature work differently. The feature that all four support, in beta, is the agent configuration of Claude Managed Agents.